`anthropic.compaction` spans were where some queries from the Claude API's OpenTelemetry beta read a compaction's model or token usage. To migrate such a query, point it at the `anthropic.model_request` spans nested under each compaction span and read the model or token usage from those.

```
anthropic.compaction
  anthropic.model_request   <- read model and token usage here
```